`404`, `401` and `403` separate three kinds of key trouble on the Access Transparency transparency log endpoints (beta, Compliance API):

| Status | Key problem |
| --- | --- |
| `404` | No key sent, or the key is neither a Compliance Access Key nor a Console Admin API key |
| `401` | Key is invalid, deactivated or expired |
| `403` | Key lacks the required scope |

A `404` can also reach a valid key that has no log to read or asks for an unavailable position. Every error arrives in the standard Compliance API JSON error envelope, text and binary endpoints included.